**Review notes: an Agent Skill with everything in one file**

The Skill under review is a custom Agent Skill for Claude that answers questions about a company database. Its directory contains only `SKILL.md`. The body of that file includes a query workflow, a full schema for each of several data domains, and a paragraph asking Claude to write Python validation code on every task.

**Comment 1: the body is carrying too much.** The `SKILL.md` body is Level 2 content, meant for procedural knowledge such as workflows, best practices and guidance. It loads when the Skill is triggered, and its expected cost is under 5k tokens. Schemas pasted here come into context along with the instructions, even for tasks that never touch them. Keep the workflow in the body.

**Comment 2: move each schema to its own file.** Resources are the content type suited to factual lookup. Claude reads only the files that a task needs, so a Skill can hold dozens of reference files. A task that needs just the sales schema loads that one file, and the others sit on the filesystem at zero tokens.

**Comment 3: replace the generated validation with a script.** Code is the content type to use for reliability, since a script performs a deterministic operation. It is also far more efficient in tokens than code generated during the task. With a bundled script such as `validate_form.py`, Claude receives only the output, like "Validation passed" or a specific error, and never loads the script's code.

**Comment 4: keep advice as prose.** Written instructions are strongest at flexible guidance, so the notes on approaching a query should remain in Markdown.